After a rough week of outages, a site reliability engineer wants to ask an AI agent several things at once: which incidents are open, who is covering tonight, whether a colleague's shift swap went through, and what last month's post-incident reviews said. Her team keeps all of that in Rootly. The Rootly MCP server, offered as a connector in the Claude marketplace, covers each of those questions. Through the Rootly API, agents can query and manage incidents, alerts, on-call schedules and overrides, teams, services, workflows, retrospectives and reliability metrics. The swap she is checking is an on-call override, and the post-incident reviews are retrospectives. The listing says agents can manage these records as well as query them.